`ai_companion:read:search` is the OAuth scope that Zoom MCP needs for semantic MCP search; Zoom labels it as searching across Zoom Meeting, Zoom Chat and Zoom Doc and returning the most relevant results for the query. Two Meeting scopes sit beside it in the Zoom plugin's OAuth guide. `meeting:read:search` is needed for the `search_meetings` tool, and `meeting:read:assets` is needed for the `get_meeting_assets` tool.